Mei has registered her tools for a museum's collection API, but nothing is listening on the network yet. She needs the few lines that turn her tool definitions into a web endpoint.

The TypeScript scaffold in the `build-mcp-server` skill, part of Anthropic's mcp-server-dev plugin, serves MCP over Express in stateless mode, meaning each request gets its own transport:

```typescript
const app = express();
app.use(express.json());

app.post("/mcp", async (req, res) => {
  const transport = new StreamableHTTPServerTransport({
    sessionIdGenerator: undefined, // stateless
  });
  res.on("close", () => transport.close());
  await server.connect(transport);
  await transport.handleRequest(req, res, req.body);
});

app.listen(process.env.PORT ?? 3000);
```

Setting `sessionIdGenerator: undefined` is what makes it stateless. The handler closes the transport when the response closes, connects Mei's `McpServer` instance, `server`, to it, and passes along the request with its parsed JSON body. The app listens on the `PORT` environment variable, or on 3000 when that is unset.